The accessibility checklist in the data-visualization skill of Anthropic's Data Analyst plugin has six items to confirm before sharing a visualization:

1. The chart works without color, because patterns, labels, or line styles differentiate the series.
2. Text is readable at standard zoom level.
3. The title describes the insight, not just the data.
4. Axes are labeled with units.
5. The legend is clear and positioned without obscuring data.
6. The data source and date range are noted.